An internal operations tool, written in Ruby for a publishing house, has to call an undocumented path on the Claude API. The developer began a small `net/http` wrapper and soon found it necessary to copy in the API key handling and write a retry loop.

The Anthropic Ruby SDK makes that wrapper unnecessary. The client's `request` method reaches undocumented endpoints and keeps the client's benefits, such as authentication and retries. It takes the HTTP `method:`, the `path:`, `query:` values, `headers:` and a `body:`.

```ruby
anthropic = Anthropic::Client.new

response = anthropic.request(
  method: :post,
  path: '/undocumented/endpoint',
  query: {"dog": "woof"},
  headers: {"useful-header": "interesting-value"},
  body: {"hello": "world"}
)
```

The path and values shown are placeholders, and the developer swaps in the ones that the tool needs.